**Input material for synthesizing an Agent Skill**

Synthesizing an Agent Skill means giving existing project knowledge to an LLM so that it can write the skill. Good material to provide includes:

- Internal documentation, runbooks and style guides
- API specifications, schemas and configuration files
- Code review comments and issue trackers, which capture recurring concerns and reviewer expectations
- Version control history, especially patches and fixes, which reveals patterns through what actually changed
- Real-world failure cases and their resolutions